**Can I send my own `anthropic-version` value with the Anthropic Python SDK, and is it safe to do so?**

You can, at two levels. `default_headers` on the client applies to all of its requests, and `extra_headers` on a call applies to that request alone:

```python
from anthropic import Anthropic

# Every request
client = Anthropic(
    default_headers={"anthropic-version": "My-Custom-Value"},
)

# One request
client.messages.with_raw_response.create(
    max_tokens=1024,
    messages=[{"role": "user", "content": "Hello, Claude"}],
    model="claude-opus-5-6",
    extra_headers={"anthropic-version": "My-Custom-Value"},
)
```

`My-Custom-Value` is a placeholder. There is a risk involved: overriding default headers might produce incorrect types, along with other unexpected or undefined SDK behavior. Without an override, the SDK sends the API version for its own major version.